Results from the Message Batches API may come back in a different order from the requests that produced them, so position is not a reliable way to pair them up. Pairing relies on a label the developer chooses for every request, such as `ticket-0042`. No two requests in the same Message Batch can share it, and it must match `^[a-zA-Z0-9_-]{1,64}$`, meaning 1 to 64 letters, digits, underscores or hyphens. In the beta `POST /v1/messages/batches` body, this field is `custom_id`.